Marcus spent an hour with an agent designing a database schema and now wants to explore a rival design without disturbing that conversation. His workaround is pasting the old messages into a fresh chat. The Claude Agent SDK for Python offers `fork_session()` for this: it copies a session's transcript into a new session, where he can head in another direction while the original stays exactly as it was.

```python
def fork_session(
    session_id: str,
    directory: str | None = None,
    up_to_message_id: str | None = None,
    title: str | None = None,
) -> ForkSessionResult
```

Only `session_id`, the UUID of the session to copy, is required. The call is synchronous and needs no `await`. Marcus doesn't remember which project folder held the session, so he omits `directory`, and the SDK searches every project directory. The copy does not carry over the original's file checkpoints.